**Q: Are MCP extensions purely on/off, or can they be configured?**

They can be configured. According to SEP-2133, the Model Context Protocol (MCP) proposal created on 2025-01-21, extensions may have settings, and those settings are sent in client/server messages to allow fine-grained configuration. An extension here means an optional addition to the MCP specification that defines capabilities beyond the core protocol. The wording is "may", so an extension can have settings but is not obliged to. Because SEP-2133 reached Final status and is kept as a historical record, it doesn't reflect later protocol changes; rely on the current MCP specification and its changelog for authoritative requirements.